**Q: Where do I hook Claude Cowork up to our systems? And who decides what it can reach?**

Go to Customize → Connectors in Claude Cowork. Connectors are the links that let Cowork work directly with your systems, which makes it more powerful. You control the permissions and access. For a finance task such as an intercompany reconciliation, examples include NetSuite for pulling general ledger detail and intercompany subledgers, Microsoft 365 for building the workbook in Excel, and, optionally, Google Drive for reading the FX rate sheet and prior-period recon from a shared close folder. All of them are set up from that same Connectors page.